**When saved Channel instructions take effect**

The **Channel instructions** field on the Claude Tag Configure page holds standing guidance for one Slack channel. After you edit the field and save it, the change applies to new sessions started in that channel. A new session is therefore the place to check how Claude follows the updated wording.